**Where's the account setting that turns on Opus 4.8 fallback for Fable 5?**

*I'd like to flip it once for our whole account and be done.*

There isn't one. Fallback from Claude Fable 5 to Opus 4.8 has neither an account-level nor a session-level switch, so every API call has to carry the fallback configuration itself. When a call without fallbacks turned on is blocked by Fable 5's safety classifiers, it comes back as a refusal; nothing silently retries it on Opus 4.8.

You can configure it with the server-side `fallbacks` parameter (available on the native Claude API and Claude Platform on AWS), or send your calls through an Anthropic SDK client that has the refusal-fallback middleware installed. The two are mutually exclusive, so pick one for a given client.